Priya, a data engineer, has drafted a notebook she hopes to contribute to Anthropic's collection of example guides for building with Claude. Half of it is working code and half is background theory, and she wonders which half should carry the weight.

The cookbook-audit skill in the anthropics/claude-cookbooks repository, which audits Anthropic Cookbook notebooks against a rubric, names its content philosophy "Action + Understanding." Under that philosophy, cookbooks are primarily action-oriented: they show readers how to get something done. They also strategically incorporate understanding, and they are informed by the Diataxis framework.

For Priya, this means the working code leads. Her theory stays where it helps readers see why the approach works, added at chosen points rather than forming the body of the notebook.